**Drafting an 8D on the standard structure**

An 8D report can still be drafted when a plant's controlled template cannot be reached. The fallback has two parts: Claude builds the draft on the standard eight-discipline structure, and it raises a flag saying that the controlled template was not available. This fallback is one row in the degradation table of `inspection-to-capa`, the skill in Anthropic's Claude for Manufacturing plugin that ends on the 8D and its redacted customer pack.